**Ignoring non-tool events while collecting tool input (Python)**

A hand-written accumulator in the Anthropic Python SDK should touch only `tool_use` blocks and their JSON deltas, keep one string per block, and survive invalid JSON from fine-grained tool streaming. This loop does that for a file-writing tool:

```python
import json
import anthropic

client = anthropic.Anthropic()
tool_inputs: dict[int, str] = {}

with client.messages.stream(
    model="claude-sonnet-5-6",
    max_tokens=65536,
    tools=[{
        "name": "make_file",
        "description": "Write text to a file",
        "eager_input_streaming": True,
        "input_schema": {
            "type": "object",
            "properties": {
                "filename": {"type": "string"},
                "lines_of_text": {"type": "array"},
            },
            "required": ["filename", "lines_of_text"],
        },
    }],
    messages=[{"role": "user", "content": "Write a poem to poem.txt"}],
) as stream:
    for event in stream:
        match event.type:
            case "content_block_start" if event.content_block.type == "tool_use":
                tool_inputs[event.index] = ""
            case "content_block_delta" if event.delta.type == "input_json_delta":
                tool_inputs[event.index] += event.delta.partial_json
            case "content_block_stop" if event.index in tool_inputs:
                try:
                    print(json.loads(tool_inputs[event.index]))
                except json.JSONDecodeError:
                    print(f"Invalid tool input: {tool_inputs[event.index]}")
```

The filtering comes from the `if` guards on each case of `match event.type`, and `event.index` keys the dictionary.